find-tag-gaps is a skill included in the Claude marketplace plugin Competitor Shop Tracker for Etsy. It finds the tags that top Etsy listings have in common and that the seller's own listing does not use. The skill is meant for three kinds of request: a seller asking what tags competitors use, asking which tags are missing, or wanting to compare tags with top listings.